A backend developer asks Claude Code to find every caller of an old billing function before she deletes it. No list of files comes back, and Claude gets this message in place of results:

```text
The search failed, so this is not a "no matches" result: matches may exist.
```

She wonders whether the function is unused and safe to remove. She can't conclude that yet. This tool error means a Grep or Glob search, which Claude Code runs through the search program ripgrep, failed before returning any result, so whether matches exist is unknown.

The first time it appears, she needs to do nothing. The message itself tells Claude to run the search once more, and to tell her that searches are failing if the second try also fails. Only when Claude reports repeated failures does she need to capture ripgrep's error for a bug report.